Half-written files keep showing up in a firmware-porting agent's output, and its developer suspects the small ceiling set on each response. On the Claude API that ceiling is `max_tokens`, the cap on output tokens per request. Raising it is a quality lever rather than a saving. In Anthropic's tests, setting `max_tokens` to 64,000 solved up to 57 points more tasks on one coding benchmark, and cost per solved task did not rise. Latency was neutral.

The gain is not universal: on another benchmark the higher cap brought none. The developer should raise `max_tokens` to 64,000, re-run the agent's evaluation tasks, and compare both pass rate and cost per solved task with the old cap. For lower output spend, asking for shorter answers is the lever that saved money, about 13% in Anthropic's tests.